A university lab manager types only "new freezer booking rules" and wonders how an assistant could write a good message to the team from so little. The `draft-announcement` command in the partner-built Slack plugin (anthropics/knowledge-work-plugins) handles thin input by telling Claude to start with clarifying questions before any drafting. There are five:

- Which channel should the announcement be posted in?
- Who is the target audience?
- What is the key message or call to action?
- Is there a deadline or date to highlight?
- What tone is appropriate: formal, casual, or urgent?

Claude is instructed to skip any question that the provided context already answers. Had the manager mentioned that the rules start next Monday and are meant for the graduate students, the questions about date and audience would be dropped, and Claude would ask only about what remains unclear.